Agent Skills in the Claude API Java SDK are a non-beta feature, so message requests go through `client.messages()`. Three Java types are involved in the request: `ContainerParams`, `SkillParams` and `CodeExecutionTool20260521`. The output file is fetched with a separate call on the client that takes the file's id:

```java
client.files().download(fileId);
```